Before an analysis is shared, its underlying data should pass six tests. Were the right tables used (source verification)? Is the data current enough, with its "as of" date recorded (freshness)? Are time series and segments free of unexpected gaps (completeness)? The final three concern null handling, deduplication and filter verification. These six make up the data quality group of the pre-delivery quality assurance checklist in validate-data, a skill in Anthropic's Data Analyst plugin.